**The people-report skill: purpose and report types**

Anthropic's knowledge-work-plugins repository on GitHub includes a human-resources plugin, designed primarily for Cowork, Anthropic's agentic desktop application, and also usable in Claude Code. One of its skills, people-report, turns HR data into people analytics reports. Its stated aim is to analyze workforce data so that trends, risks, and opportunities come to the surface.

The skill's description names four typical occasions for using it: pulling a headcount snapshot for leadership, analyzing turnover trends by team, preparing diversity representation metrics, and assessing span of control and flight risk across an organization. Each occasion lines up with one of four report types.

A **Headcount** report is a snapshot of the organization as it currently stands, broken down by team, location, level, and tenure. An **Attrition** report analyzes turnover, separating voluntary from involuntary departures, and examines it by team and as trends. A **Diversity** report gives representation metrics by level, by team, and across the pipeline. An **Org Health** report looks at structure and risk: span of control (how many people report to a manager), management layers, team sizes, and flight risk (the chance that employees will leave).

Alongside the report types, people-report lists key metrics under four headings: retention, diversity, engagement, and productivity. The two lists are organized differently. Only diversity appears by name in both, while engagement and productivity are metric categories with no report type of the same name.